Claude for Financial Services connects Claude to the data sources and tools that financial professionals use every day. With those connections in place, an analyst no longer has to juggle multiple browser tabs to collect information. The product also improves source verification, which reduces the risk of the errors that come from gathering data by hand.